An IT administrator at a logistics company has switched off every helper program that developers run on their laptops to give Claude Code extra tools. One team now misses the small inventory lookup server it uses daily, and she wants that single program back without reopening the rest.

The switch she turned off is **Allow local MCP servers** in the Enterprise Admin Console, which requires Claude Code 2.1.335 or later and stops local (stdio) MCP servers. To make an exception, she opens the console's **Claude Code** page and adds an `allowedMcpServers` list to its JSON. The inventory server goes in as a `serverCommand` entry holding its exact command and arguments.

She should first check the **Connectors** page. If **Allowed plugin MCP servers** is filled in there, Claude Code ignores the list in the JSON, and the local server doesn't start.